Once the last fragment of a streamed reply has been printed, a Rust tool may want to add a usage line beneath it. The Claude API Rust SDK keeps that figure on the complete message, at `message.usage.output_tokens`, and the complete message is obtained from the stream with `final_message()`:

```rust
let message = stream.final_message().await?;
println!("\n{} output tokens", message.usage.output_tokens);
```

This pattern assumes an accumulating stream, one opened as `client.messages().create_stream(params).accumulate().await?`, where `accumulate()` comes before `.await` so that the message gets built during streaming.